**Q: A teammate told me that upgrading our Claude computer use agent to `computer_toolset_20260801` is a one-word edit to the tool type. True?**

Not quite. The request itself changes in two places, and the agent loop needs further updates as part of the same migration.

First, stop sending the beta header. Whether you used `computer-use-2025-11-24` or `computer-use-2025-01-24`, toolset requests go out without it.

Second, rewrite the entry in `tools`. Beyond setting `type` to `computer_toolset_20260801`, delete five fields that the toolset rejects: `name`, `display_width_px`, `display_height_px`, `display_number` and `enable_zoom`. Any one of them left behind is enough to be rejected. The smallest valid entry is this:

```json
{ "type": "computer_toolset_20260801" }
```

Be aware that this bare form has zoom enabled, which is the toolset's default.